`from_shared` blocks guarantee shared content in the `k12-lesson-differentiation` skill of Anthropic's k12-teacher-skills repository, so the skill's O6 alignment check aims at document-specific blocks and the prose of the teacher plan. O6 also confirms that the exact `shared.standard_code` string appears in the `eyebrow` field of each of the three tier documents, in this format:

`"[Grade] [Subject] · [standard_code]"`

The standard must therefore be named on every tier, not only in the teacher plan, and mismatches are fixed before the documents are made.